A warehouse robotics developer already has his own signing authority in `data/ca.crt` and `data/ca.key`. To let Claude reach his private control tools, he still needs a certificate covering addresses like `echo.` plus his assigned domain.

The local quickstart for MCP tunnels on Claude Platform (research preview) issues the proxy a server certificate naming both the tunnel domain and its wildcard. With `TUNNEL_DOMAIN` exported, on macOS or Linux:

```bash
cat > data/tls.ext <<EOF
subjectAltName = DNS:${TUNNEL_DOMAIN},DNS:*.${TUNNEL_DOMAIN}
authorityKeyIdentifier = keyid,issuer
extendedKeyUsage = serverAuth
EOF

openssl req -newkey rsa:2048 -nodes \
  -keyout data/tls.key -out /tmp/server.csr \
  -subj "/CN=${TUNNEL_DOMAIN}"
openssl x509 -req -in /tmp/server.csr \
  -CA data/ca.crt -CAkey data/ca.key -CAcreateserial \
  -out data/tls.crt -days 90 -extfile data/tls.ext

chmod 644 data/tls.key
```

The resulting `data/tls.crt` is valid for 90 days and pairs with the RSA 2048 key `data/tls.key`. The `chmod 644` step belongs to the macOS and Linux instructions; the Windows PowerShell version omits it.